MCP tunnels come in two separate setups. The Claude Enterprise tunnel makes a private Model Context Protocol (MCP) server available as a custom connector, so an organization's members can use that server while working in claude.ai. It does not cover developer access. For the Messages API or Claude Managed Agents to use the same server, the organization sets up another MCP tunnel, this one on Claude Platform.